`claude-haiku-4-5-20251001` is the model ID of Claude Haiku 4.5 on the Claude API. It names a pinned snapshot of the model. A shorter form, `claude-haiku-4-5`, also exists on the Claude API as a convenience alias, and it resolves to that same dated snapshot.

```
Model ID: claude-haiku-4-5-20251001
Alias:    claude-haiku-4-5
```